A developer who wants Claude to read a webpage or PDF by URL can choose either the Messages API or Managed Agents when building on the Claude API, Claude Platform on AWS, or Claude Models on Google Cloud (Anthropic managed). All three platforms list the capability as available for all models under both APIs, so neither the choice among them nor the choice of model rules it out. The feature that does this retrieval is the web fetch tool, named `web_fetch`.